Subtitles for documentary films are translated by a service on `claude-opus-4-6`. For long films, the developer wants another model to propose a consistent approach to names and jargon, and he picks `claude-sonnet-4-6` because the version numbers match. The request is refused with a 400.

This is a pairing rule of the Claude API advisor tool (beta, header `anthropic-beta: advisor-tool-2026-03-01`). The executor, meaning the top-level `model`, needs an advisor at least as capable as itself, and `claude-sonnet-4-6` is not valid for `claude-opus-4-6`.

The valid advisors are `claude-mythos-5-2`, `claude-fable-5-2`, `claude-mythos-5-1`, `claude-fable-5-1`, `claude-mythos-5`, `claude-fable-5`, `claude-opus-5-6`, `claude-sonnet-5-6`, `claude-opus-5-5`, `claude-opus-5`, `claude-opus-4-8`, `claude-opus-4-7`, `claude-opus-4-6`, `claude-sonnet-5-5`, `claude-sonnet-5`, and `claude-haiku-5-5`. A newer Sonnet works:

```json
{"type": "advisor_20260301", "name": "advisor", "model": "claude-sonnet-5"}
```

Choosing `claude-opus-5-6` returns a 400 if the organization doesn't meet that model's data retention requirement.